`assertion` and `exchange` are the two nested blocks under `supplier: oauth_exchange` in the settings file of a self-hosted Claude Managed Agents server. They apply when your model gateway takes short-lived tokens. `assertion` holds the `url` of the HTTP callback that you build and the `auth` that the server uses to reach it. `exchange` holds the OAuth `token_url` and the `grant_type`.

```yaml
inference:
  credentials:
    supplier: oauth_exchange
    assertion:
      url: "https://app.example.com/assertion"
      auth: { type: mtls, cert_file: /etc/callback/client.pem, key_file: /etc/callback/client.key }
    exchange:
      token_url: "https://login.example.com/oauth2/token"
      grant_type: "urn:ietf:params:oauth:grant-type:jwt-bearer"
```